`destination_id` is the single path parameter of the Claude API's Retrieve a Telemetry Destination endpoint. It is a string holding the ID of the telemetry destination to read, and such IDs take the form `tdst_...`. The value fills the last segment of the URL, selecting which OpenTelemetry destination's configuration, state, and delivery results come back.

```
GET /v1/organizations/telemetry_destinations/{destination_id}
```